Moving a Claude Managed Agents (beta) scheduled deployment off an archived subagent, or off a retiring or retired model, takes three steps in order:

1. Update the agent. Remove or replace the archived subagent, or make the agent changes that a model retirement calls for.
2. Update the deployment, passing the same agent ID again in `agent` (`Agent` in C# and Go), so it adopts the agent's latest version.
3. Unpause the deployment if it is paused.